The `/code-review` command belongs to the code-review plugin in the anthropics/claude-plugins-official repository and reviews a pull request with several agents. Its instructions cover the case where the review finds no issues. If the `--comment` argument was provided, Claude is told to post a summary comment on the pull request with `gh pr comment`, in this format:

```markdown
## Code review

No issues found. Checked for bugs and CLAUDE.md compliance.
```

Both conditions apply: no issues were found, and `--comment` was passed. Without `--comment`, the command posts no GitHub comments.